**One response: a build call, a wait call and an unrun server tool**

*`stop_reason` is `tool_use`. An older async job has finished too. How many messages do I send, and do I sit on the wait?*

Send one `user` message to the Claude Messages API that answers the response's `tool_use` blocks. It can mix first results and late results. The build's first result may carry `status: "running"`, and the older job's outcome goes beside it.

Answer the wait call in that message right away. The wait tool is what Claude calls when it has nothing to do until a result arrives, and you normally hold it. Here the API runs the pending server tool or MCP connector call only on your next request, so holding the wait would delay it.